**What does INVALID_PURPOSE mean when Claude Desktop connects through our gateway?**

*We run Claude Desktop on third-party (3P) behind our own LLM gateway and get `Unable to connect to API (INVALID_PURPOSE)`. What is it complaining about?*

It is a TLS problem. One of the certificates in the chain behind your gateway's address isn't valid for the job it is doing. There are two causes. In the first, a root or intermediate certificate isn't marked as a certificate authority (CA). In the second, a certificate's extended key usage leaves out server authentication. Go through the root and intermediate certificates in the gateway's chain and confirm that each is marked as a CA, then confirm that no extended key usage in the chain omits server authentication.